**Hi all, beginner question. I made a key on the Admin keys page in the Claude Console and tried to pull chat messages from the Compliance API. It says I lack a scope, but I never saw a way to add it.**

That key type cannot have it. A Console Admin API key (`sk-ant-admin01-...`) created on the Admin keys page can't hold `read:compliance_user_data`, so user-data endpoints such as chats and messages answer with a 403 `permission_error`. Reading messages takes a Compliance Access Key created in claude.ai with that scope selected.

If the Activity Feed is all you need, point the Admin API key here:

```text
GET /v1/compliance/activities
```

That works when the key carries `read:compliance_activities`, which keys created while the Compliance API was not enabled do not have.